**Which checks apply to each modernization phase**

A phased modernization plan has to say how each phase's work will be checked. In Anthropic's code-modernization plugin, the choice is made phase by phase from five methods: manual UAT, property-based tests, dual-execution diff, contract tests and characterization tests. The combination chosen for each phase is recorded in the Modernization Brief, the file `MODERNIZATION_BRIEF.md` produced by `/code-modernization:modernize-brief`, under section 6, which is titled Validation Strategy.